Devon, a freelance data analyst, has a terminal open, an Anthropic API key in an environment variable, and a file ID that a client pasted into chat. Before writing any code, Devon wants a quick look at what the file is called and how big it is.

One curl command to the Claude API's Get File Metadata endpoint, part of the Files API, does the job:

```bash
curl https://api.anthropic.com/v1/files/$FILE_ID \
    -H 'anthropic-version: 2026-10-21' \
    -H "Authorization: Bearer $ANTHROPIC_API_KEY"
```

Devon sets `FILE_ID` to the client's ID and `ANTHROPIC_API_KEY` to the key. The host is `api.anthropic.com`, the version header carries `2026-10-21`, and the key is passed as a bearer token in the `Authorization` header. A successful call returns a `FileMetadata` object, in which `filename` and `size_bytes` answer Devon's two questions. This form is for the Claude API directly; AWS, Google Cloud and Microsoft Foundry use other hosts and credentials.